For a class on product strategy, a student has to trace the order in which one software company released its tools and how its leader characterized each. She picks Bito, which builds developer agents on Claude. According to Anthropic's case study on the company, Bito's first innovation was its AI Code Review Agent. CEO Amar Goel said that this agent "completes a detailed code review like a human." More advanced tools followed, among them Bito Wingman, which Goel described as "a coding agent that understands complex commands and acts on your behalf." Her timeline thus has review first and Wingman afterward. The two quotations show the difference in role: the first product examines code, while the later one carries out commands for the developer.